Counting the tokens of a Claude API request in Rust does not require describing the request a second time. With Anthropic's beta `anthropic` crate, the params already built for a message can be converted and passed to the counting method:

```rust
let params = MessageCreateParams::new(
    "claude-opus-5-6",
    [MessageParam::user("What is the capital of France?")],
    16000,
);
client.messages().count_tokens(MessageCountTokensParams::from(&params))
```

The conversion target is `MessageCountTokensParams`, and the method that receives it is `count_tokens`.